**The `period` field of a Claude apps gateway spend limit**

`period` is the interval over which a Claude apps gateway spend cap counts spending. The allowed values are `daily`, `weekly`, and `monthly`. A scope, meaning the user, group, or organization that a cap targets, can hold one cap per period. The gateway enforces each of those caps independently, so a developer who is over any one of them is blocked.

```json
{"scope": {"type": "organization"}, "amount": "50000", "period": "monthly"}
```